`url_sources` is an optional parameter of the Claude API's web fetch tool. Setting its `client_tool_results` field to `{"type": "none"}` stops Claude from fetching URLs that appear only in client-side tool results, meaning the results your own application returns for its tools. Without this restriction, those results are one of the places a fetchable URL can come from.

```json
{
  "type": "web_fetch_20250910",
  "name": "web_fetch",
  "url_sources": {
    "client_tool_results": { "type": "none" }
  }
}
```